`/store-sales` and `/compare-store-periods` are commands in Windsor.ai for E-commerce, a plugin in the Claude marketplace. `/store-sales` shows orders, revenue and average order value over time across connected stores, together with the best-selling products. `/compare-store-periods` sets this period against the previous one for every connected store on orders, revenue, average order value and units, and shows what moved most.